**Claude opened a page on a blocked domain in Claude Tag**

An admin may block a domain in Claude Tag and still see Claude open a page on it from a Slack channel. When the session runs in an Anthropic-hosted environment, one cause to check is how the page was opened. Domain blocks act on requests that Agent Proxy receives, while some pages are governed by the environment's network access setting and aren't subject to the block. Those are the pages Claude opens with its built-in fetch tool.